**Seeing what the coordinator delegated, and to whom**

To log the tasks and follow-ups that a coordinator hands out in a Claude Managed Agents (beta) multiagent session, read the primary (session-level) stream. Each outgoing message gives its recipient in `to_session_thread_id` and `to_agent_name`, and its body in `content`. The event type is `agent.thread_message_sent`. It is not reserved for the coordinator: on any thread's stream, it shows that this particular thread sent something to another thread.